A raw JSON schema is what `client.Messages.New` expects when the Claude Go SDK requests structured outputs, meaning replies from Claude in JSON that follows a schema. `client.Messages.New` is the stable method. Supplying a Go struct as the schema is a separate, beta capability, and it goes through `client.Beta.Messages.New` with the beta parameter types:

```go
OutputConfig: anthropic.BetaOutputConfigParam{
	Format: anthropic.BetaJSONOutputFormatParam{Schema: &contact},
},
```

In that fragment, `contact` is a variable of your struct type inside an `anthropic.BetaMessageNewParams` value.